Where do the model, the system prompt, the tools, the MCP servers and the skills go when building on the Claude Managed Agents beta? They belong to the agent, as the top-level fields `model`, `system`, `tools`, `mcp_servers` and `skills`. A session then points at that agent through its own `agent` field, using an ID such as `agent_abc123`. Work therefore always begins with the request that defines the agent, which is named CreateAgent and is called as `client.beta.agents.create` in Python and TypeScript.